Picture a long Claude API conversation in which the client trims the oldest messages between two requests. A thinking block already rejected by the preserved-thinking check now sits at a different index, and client-side compaction would move it likewise. Position-based counting would log a second loss that never happened. `drop_block_probe.py`, which replays captures to find these drops, identifies the block by its own content for this reason. The value it records but does not use as a key is the `input_transformations` entry's `path`.